A developer at a tutoring company has built one app that opens in the meeting sidebar, in the main Zoom window and in the chat sidebar. She wants each screen to offer only the features that will work where the app is loaded.

The Zoom Apps SDK calls these surfaces running contexts, and not all APIs are available in all of them. Meeting APIs, for example, are available in `inMeeting` but not in `inMainClient` or `inChat`. The running-contexts guide of the zoom-apps-sdk skill, part of the partner-built Zoom plugin for Claude in anthropics/knowledge-work-plugins, says to check availability with `getSupportedJsApis()`:

```javascript
const { supportedApis } = await zoomSdk.getSupportedJsApis();
```

The call is awaited, and `supportedApis` is destructured from its result. She can then test that list with `includes()` for an API name, such as `'authorize'` or `'runRenderingContext'`, before showing the matching control.